**Handling an organization of an unfamiliar kind**

Code that sorts organizations into Enterprise, Team and Claude Console groups needs a fallback branch for everything else. Two cases belong in it. The first is null, which the Claude API's Compliance API reports for an organization of any other kind. The second is a string other than `claude_enterprise`, `claude_team` or `claude_platform`, which is possible because new values can be added. Both cases concern the `organization_type` field in the response of `GET /v1/compliance/organizations`, and both should get the same treatment.